An agent that must fetch its rulebook piece by piece may rule on a borderline case after reading only part of it, or use up its turns paging through. The Claude Cookbook observed this trade-off on August 9, 2026 with a medium-effort, cached Sonnet claims agent on the Claude API. With a lean system prompt and the manual available only on request, cost per task was $0.0207 and $0.0210, roughly level with an explicit cache breakpoint on the system block, yet one of 10 claims was missed in each trial. The technique is called tool wrapping, implemented there as a `read_manual` tool.